A website-migration service runs its jobs on Claude Managed Agents, and every customer's browser tab makes the backend check session status once a second. With a few dozen tabs open, the status checks start being throttled, even though Messages API usage is low.

Claude Managed Agents endpoints have their own rate limits for each organization, separate from the Messages API rate limits. Read endpoints, such as retrieve, list, and stream, allow 1,200 requests per minute. Create endpoints, such as those for agents, sessions, and environments, allow 300 requests per minute.

One check per second is 60 reads per minute, so 20 tabs use the entire read allowance of 1,200. The backend should check each session less often and share one result among the tabs watching it. New migrations draw on the create limit, so their session launches must stay within 300 per minute across the organization.